**Q: My manager always asks me to justify a price. Am I right that Claude for Manufacturing gives me something internal I can hand over instead of reworking the numbers?**

Yes. The quote-build skill produces an internal cost-basis sheet so that the estimator can give it to a manager and defend the price without re-deriving it. The sheet holds the full cost buildup with every source cited, the comparable jobs used and how they differ from this one, the margin applied, and every assumption made.

It also carries the figures block, which lists every count of orders, lines and comparables and every extended figure, each with the filter or arithmetic behind it. That block is internal only and never appears in the customer quote.